Host privilege is required to turn on live transcription in a Zoom Video SDK session on Linux. The host starts and stops it, and the participants get the resulting messages by callback. For that reason, the video-sdk/linux skill of the partner-built Zoom plugin guards `startLiveTranscription()` with a test of `canStartLiveTranscription()`. The interface that carries both methods is `IZoomVideoSDKLiveTranscriptionHelper`, returned by `video_sdk_obj->getLiveTranscriptionHelper()`, where `video_sdk_obj` is the SDK object.

```cpp
IZoomVideoSDKLiveTranscriptionHelper* ltt = video_sdk_obj->getLiveTranscriptionHelper();

if (ltt->canStartLiveTranscription()) {
    ltt->startLiveTranscription();
}
```